**Q: Setting up an environment for the totalVI CITE-seq workflow in the Bio-Research plugin. Which Python packages does it import?**

Five packages appear in the prerequisites: `scvi`, `scanpy`, `mudata`, `numpy` and `pandas`. The workflow is in `citeseq_totalvi.md`, a reference in the scvi-tools skill of Anthropic's Bio-Research plugin that analyzes CITE-seq data (RNA plus surface proteins) with the totalVI model. Its opening block also prints the installed scvi-tools version:

```python
import scvi
import scanpy as sc
import mudata as md
import numpy as np
import pandas as pd

print(f"scvi-tools version: {scvi.__version__}")
```

The aliases carry through the later steps. `sc` is scanpy, used for loading 10x files, quality control and clustering, while `md` is mudata, used for reading `.h5mu` files.